`onFailure: "block"` matters on Claude Code's `PreSkillShellCommand` event (v2.1.332 or later), which fires before an injected command, a shell command run while a skill loads. If a `command`, `http`, or `mcp_tool` hook fails, for example by exiting 1 with no JSON output, or times out, the command runs unless the hook's failure is set to block the action:

```json
{ "type": "command", "command": "${CLAUDE_PROJECT_DIR}/.claude/hooks/block-rm.sh", "args": [], "onFailure": "block" }
```

One exception applies: in a Code Mode session where Claude has already run code, a timeout blocks the command by default.